Owen manages laptops for an engineering department. He pushed the collector's address to every machine through an MDM profile, yet Claude Code telemetry still flows through the Claude apps gateway relay.

Before exporting a signal directly, Claude Code checks the endpoint, and one check is where the setting came from. `OTEL_EXPORTER_OTLP_ENDPOINT` has to be delivered by the gateway itself, in a managed policy's `env` block. The same variable in an MDM profile or a local `managed-settings.json` leaves exports on the relay.

Another check concerns `otelHeadersHelper`. It must not be set in any settings source, whether an administrator or the developer put it there. Any failed check keeps that signal on the relay.

Owen asks the gateway administrator to set the variable in `gateway.yaml`, then looks for leftover `otelHeadersHelper` entries. Each machine also needs Claude Code v2.1.265 or later.